`claude-opus-5-6` is the Claude API ID of Claude Opus 5.6, the model Anthropic recommends as a first choice to anyone undecided among its models. It handles most workloads well and is designed for long-running agentic coding and knowledge work. One caveat applies before adoption: an organization that uses zero data retention should review the data retention requirements before it selects Claude Opus 5.6.